**What does `compact-2026-09-04` change for preserved thinking?**

That beta is on-demand compaction on the Claude API. With it, two patterns become append-only: keep-tail compaction, and background compaction, where a second request writes the summary while the session continues and the summary is swapped in later. Append-only matters on models with preserved thinking, such as Claude Fable 5.2 and Claude Sonnet 5.5, because each `thinking` block must match the conversation that produced it. Without the beta, these two patterns are recurring Tier 3 breaks with no append-only client-side form, which leaves you sending `drop_block` from the swap onward or stripping thinking from the kept turns.